**Q: How should I restrict a Claude API federation rule so only our GitHub Actions deploy job matches? Is the repo name enough?**

Use IDs where you can, since a name can be taken by someone else after a rename or deletion. A Workload Identity Federation rule should match on token `claims` that identify the workload: the repository, its owner, the branch or environment, and the event that started the run. On GitHub Actions, `repository_id` is the claim for identifying your repository. Inside an `anthropic_federation_rule` resource in the Anthropic Terraform provider, that looks like this:

```hcl
match = {
  claims = {
    repository_id       = var.github_repository_id
    repository_owner_id = var.github_repository_owner_id
    ref                 = "refs/heads/main"
    event_name          = "push"
  }
}
```

Both variables are strings holding GitHub's numeric IDs.